**Fallback after a flagged response in Claude Code 2.1.359**

Fallback after a flagged response is the case where Claude Code hands the work to a fallback model once a response has been flagged. Version 2.1.359, released January 5, 2027, improved that handover by telling the fallback model which tool calls had already started. The change made repeated calls less likely; it was not described as ruling them out.